**Q: Do I need to copy my identity provider's public keys into the Claude Console by hand so Anthropic can verify signatures?**

Usually not. A federation issuer in Workload Identity Federation has a JWKS source setting, which controls how Anthropic gets the public keys for verifying JWT signatures. The default, `discovery`, suits any provider that serves `/.well-known/openid-configuration` at its issuer URL. Choose `explicit_url` to point directly at a JWKS endpoint.

Any issuer or JWKS URL that Anthropic fetches has to meet these conditions:

- It uses `https` on port 443.
- It has a public DNS hostname that resolves to public IP addresses.
- It is not an IP literal.

Uploading keys yourself, with the `inline` source, is meant for issuers unreachable from the public internet.